**Only the newest changelog entry, or all of them?**

*Question:* Going from an older release of self-hosted Claude Managed Agents to 0.20.0, I skimmed the 0.20.0 entry in the changelog. Done?

*Answer:* Not yet. Open `CHANGELOG.md` in the new archive and read the entry for every release later than the one you have installed, including those you're skipping. The entries cover the less common changes, and the thing to look for in particular is any security fix that calls for replacing keys.

Use the changelog for information about what changed. For the upgrade steps themselves, follow the procedure in Anthropic's upgrade guide in place of the changelog's.